**Three client registration options for a Claude connector's authorization server**

When you troubleshoot OAuth sign-in for an MCP (Model Context Protocol) server used as a Claude connector, one of three arrangements should be in place. You may be using pre-registered credentials. Otherwise, the authorization server metadata should show support for Dynamic Client Registration (DCR) by including a `registration_endpoint`, or support for Client ID Metadata Documents (CIMD) by advertising `"client_id_metadata_document_supported": true`. The connector diagnostic checklist has you confirm this as part of its discovery metadata step.